Base pricing across Claude models is written as input / output per million tokens. Claude Fable 5.2 is $8 / $40, Claude Opus 5.6 is $4 / $20, Claude Sonnet 5.6 is $2 / $10, and Claude Haiku 5.5 starts from $0.10 / $0.50. The legacy Claude Sonnet 4.6, at $3 / $15, falls between Opus 5.6 and Sonnet 5.6, which makes it more expensive than the current Sonnet on both input and output.